**How do I get Claude Code to write code that looks like the rest of my codebase?**

*I'm new to this. I'd like it to reuse our helpers and follow our style instead of starting from scratch.*

Show it examples before you ask it to build anything. Identify the files in your codebase that are relevant to the feature you want, then ask Claude Code to read and analyze those files first:

```
> Read the math.py and document.py files
```

Reading them gives Claude two things: examples of your coding patterns, and knowledge of existing functionality it can build upon. Only after that should you move on to asking for a plan and then the implementation.